# Worked example: booking a team meeting through an MCP prompt

A developer working in Claude Code needs a room for eight people on March 1, 2027. The team's MCP server, connected as `rooms`, has the tools `find_available_rooms` and `book_room`. It also has a prompt, meaning a saved message, called `book_team_meeting`. The prompt is a function written with the MCP Python SDK and has one required argument, `day`.

The developer types `/`, selects the prompt from the list with the Tab key, and sees its full name filled in. On the first attempt the developer presses Enter with nothing after the name. Claude Code does not run the prompt and answers that the argument `day` is missing.

On the second attempt the developer adds the date before pressing Enter:

```plaintext
/mcp__rooms__book_team_meeting 2027-03-01
```

The MCP server now calls `book_team_meeting` with that date, and the function returns this text:

```plaintext
Find an available room for eight people at 9:00 a.m. on 2027-03-01. If no room is available at 9:00, try 10:00, then 11:00. Book the first room you find, and tell me which room and time you booked.
```

Claude Code inserts the text into the conversation just as if the developer had written it by hand. From there Claude treats it as the request, calling `find_available_rooms` to look for a room and `book_room` to reserve it.

Three parties share the work. The server produces the message from the argument, Claude Code delivers it to the conversation, and Claude makes the tool calls.